**We've run agents for a while, and I'm wary of anything that rewrites their memory without me seeing it. If we turn on dreaming in Claude Managed Agents, are we stuck with whatever it changes?**

No, you decide how much control to keep. Dreaming reviews an agent's past sessions and memory store and then produces a reorganized version of the memory, and Anthropic offers two ways to handle the result. One option is to let dreaming update the memory on its own. The other is to review the changes before they're applied, which fits your case, since you see the proposed changes first. Both options were described when dreaming was announced as a research preview on May 6, 2026.